# Code review: error handling and log filters with the Rust `anthropic` crate

The change under review calls the Claude API with the Anthropic Rust SDK (public beta). It sets the log filter to `trace` for every crate and sends the output to a log store that the whole team reads.

```rust
use anthropic::{
    Client,
    types::messages::{MessageCreateParams, MessageParam, Model},
};

#[tokio::main]
async fn main() -> anthropic::Result<()> {
    let client = Client::from_env()?;
    let params = MessageCreateParams::new(
        Model::ClaudeOpus5_6,
        [MessageParam::user("Hello, Claude")],
        1024,
    );
    match client.messages().create(params).await {
        Ok(message) => println!("{}", message.text()),
        Err(e) => eprintln!("{e}"),
    }
    Ok(())
}
```

**The call is correct.** `Client::from_env()` reads `ANTHROPIC_API_KEY`, `client.messages().create(params)` sends the request, and `message.text()` gives the reply.

**Separate API errors from other failures.** The error type is `anthropic::CallError`. Import it and put this arm above the catch-all, which should stay for the remaining failures:

```rust
Err(CallError::Api(e)) => eprintln!("the API returned status {}", e.status()),
```

**A global `trace` filter records prompts.** At that level, the `anthropic::http::body` target logs request bodies and response bodies that are not streamed. It redacts known secret fields of JSON, but it leaves prompts and personal data readable. For detailed SDK logs without bodies, use `info,anthropic=trace,anthropic::http::body=off`.

**A global `trace` filter can also expose credentials.** The SDK redacts only its own targets: `anthropic`, `anthropic::http`, `anthropic::http::body` and `anthropic::credentials`. Logs from other crates can show credentials, and `trace` is the level where that happens most. Because this output is shared, exclude those crates, for example with `off,anthropic=debug`.